`text_editor_code_execution_view_result` is one of four forms that the `content` of a `text_editor_code_execution_tool_result` block can take in the Claude Messages API. It has a `content` string and a `file_type` that is `text`, `image` or `pdf`. Three numeric fields are optional and may be null: `num_lines`, `start_line` and `total_lines`.

```json
{
  "type": "text_editor_code_execution_view_result",
  "content": "first line\nsecond line",
  "file_type": "text",
  "num_lines": 2,
  "start_line": 1,
  "total_lines": 2
}
```